**Keeping secrets out of the repository when Claude Code runs in GitLab**

API keys and cloud credentials must never be committed to a repository that uses Claude Code for GitLab CI/CD (beta). On a cloud provider such as Amazon Bedrock or Google Cloud's Agent Platform, long-lived keys can be avoided by using the provider's OIDC setup where possible. For the Claude API, the key belongs in GitLab's CI/CD variables, under Settings → CI/CD → Variables, masked and protected if needed, with the name `ANTHROPIC_API_KEY`.